Two editors disagree about which draft of a Claude artifact went out to a publishing tool. One says the copy over there predates her corrections, and the other insists that he sent the latest version.

Their administrator can check the Compliance API. `GET /v1/compliance/activities` returns a `claude_artifact_sent_to_partner` activity for each export that a member sends with "Send to …" to a partner application, a third-party application listed in Claude's connector directory. These fields describe what was sent:

- `claude_artifact_id`: the artifact the file was exported from.
- `claude_artifact_version_id`: the version served to the member when they sent it.
- `mime_type`: the exported file's MIME type, for example `text/html`.
- `size_bytes`: the exported file's size in bytes.

The version ID identifies which draft left. The file's name and contents are not recorded, so the administrator cannot read the exported text from the activity.